# Worked example: exhibit captions for a maritime museum

A museum in Lisbon needs captions for forty objects and uses Claude Managed Agents (beta), where a session is one run of a previously created agent.

**Source material.** The curators' catalog spreadsheet is an uploaded file, and the website's content lives in a repository. Both are given to the agent as resources. Had the museum wanted house-style notes to carry over to future sessions, it would attach a memory store in the same manner, as a session resource of type `memory_store`.

**Research.** The web tools are tuned on the toolset `configs` entry. `enabled` switches `web_search` and `web_fetch` on. `allowed_domains` lists a few archive sites, and `blocked_domains` is available for excluding sites. `user_location` localizes the searches, while `max_content_tokens` caps how much of a long archive page is fetched. Because the environment uses `limited` networking, its `allowed_hosts` governs these two tools as well, so the archive hosts are listed there too.

**Quality.** The curators write a rubric: each caption is short, gives a date and names the material. The developer sends it as an outcome with the `user.define_outcome` event. The agent iterates, a grader evaluates the captions against the rubric, and `span.outcome_evaluation_*` events report the evaluation.

**Spending.** The session is created with a `budget` of "500". The unit is cents, so the hard cap is $5. Partway through, the session reaches it and pauses with `budget_reached`. The developer can change the budget or remove it, and either action lets the session resume.